`type: "url"`, `name` and `url` make up an entry in `mcp_servers`, the agent field in Claude Managed Agents (beta) that records where an MCP (Model Context Protocol) server lives. No auth belongs in that entry. Credentials for the URL are kept in a vault, and a session brings the vault along with `vault_ids`. These TypeScript fragments show the split:

```typescript
// In client.beta.agents.create: address only
mcp_servers: [
  { type: "url", name: "my-tools", url: "https://my-mcp-server.example.com/sse" },
],

// In client.beta.sessions.create: credentials, by way of a vault
vault_ids: [vault.id],
```